The team behind a travel-planning agent wants a line under the chat box that says what the agent just learned and which flight or hotel search comes next. Claude's progress updates, the short notes it writes between tool calls, supply that text.

Showing them on the Messages API takes three steps: set `thinking.display` to `"updates"`, send the `thinking-display-updates-2026-08-18` beta, and show every thinking block that has text. In the Python SDK with `claude-opus-5-5`, one of the supported models, where `tools` and `messages` hold the app's tool definitions and conversation:

```python
response = client.beta.messages.create(
    model="claude-opus-5-5",
    max_tokens=16000,
    thinking={"type": "adaptive", "display": "updates"},
    betas=["thinking-display-updates-2026-08-18"],
    tools=tools,
    messages=messages,
)

for block in response.content:
    if block.type == "thinking" and block.thinking:
        print(f"Update: {block.thinking}")
```

The check on `block.thinking` skips the reasoning blocks, which this display setting leaves empty.